Counts of stores, employees, customers, units, locations, properties, square feet or headcount are not money, so in a financial data pack they appear without a $ sign. The format for them is `#,##0`, which separates thousands with commas, and a negative count is shown as (123) so that it matches the other entries in its table. Anthropic's Investment Banking plugin sets this convention for operational data in Rule 2 of its datapack-builder skill, the instructions Claude follows to build such Excel workbooks.